A creator's departure doesn't unshare the Claude artifacts they shared with the organization. Team plans keep those artifacts on Explore, while Enterprise plans keep them there only when they're featured, an owner added them, or someone turned on "Show on Explore." Removing them is open to an owner or Admin. Ending the sharing takes an Owner or Primary Owner, who picks "Delete" or "Stop sharing with [organization name]" from the artifact's menu. That menu is reached by looking the artifact up by name under Published artifacts (which excludes legacy artifacts) in Organization settings > Artifacts.